# Briefing: The Four Non-Negotiable Charts in an Initiating-Coverage Report

**Subject.** This briefing covers Task 4 (Chart Generation) of the initiating-coverage skill, which belongs to the equity-research vertical plugin in Anthropic's GitHub repository anthropics/financial-services.

**Deliverable.** Task 4 produces 25-35 professional financial chart files in PNG/JPG format at 300 DPI. Of these, 25 are required and 10 are optional. Every chart that is created gets embedded in the report by Task 5 (Report Assembly), and the report calls for 1 chart every 200-300 words, so the skill asks for comprehensive coverage.

**The mandatory four.** Within the 25 required charts, four are marked mandatory and non-negotiable. Each has a fixed chart type and depends on an input that the pre-charting checklist verifies.

| Chart | Subject | Chart type | Input checked |
|---|---|---|---|
| chart_03 | Revenue by Product/Segment | Stacked area chart | Revenue by product breakdown (Task 2) |
| chart_04 | Revenue by Geography | Stacked bar chart | Revenue by geography breakdown (Task 2) |
| chart_28 | DCF Sensitivity Analysis | 2-way heatmap | DCF sensitivity matrix (Task 3) |
| chart_32 | Valuation Football Field | Horizontal bar chart | Valuation ranges (Task 3) |

DCF stands for discounted cash flow. Task 2 is the financial model, an Excel file, and Task 3 is the valuation analysis added to it.

**Other checks on the same inputs.** The checklist also looks in the Task 2 model for historical and projected financials (charts 02, 10, 11, 12), operating metrics (13) and Bull/Base/Bear scenario analysis (14). From Task 3 it expects DCF calculation details (29) and comparable companies data (30, 31).